A certificate authority (CA) left in a namespace by a removed Claude Enterprise MCP tunnel install is kept when setup finds it. To look for leftovers, list the namespace's Secrets with `kubectl -n mcp-tunnel get secrets`. Finding one from the old install means picking a different install name, repeating the namespace and connect token step, and removing any `tunnel-connect` Secret that you just created in the old namespace. Finding none means that you can ignore the `AlreadyExists` error from `kubectl create namespace mcp-tunnel`.